**I maintain a generic agent loop. Does it need a special branch for server tool calls that haven't run yet, and should I merge the responses in history?**

Neither is needed. The Claude Messages API can return `stop_reason: "tool_use"` with a server tool such as web search still waiting while your code runs its client tools. A loop needs no detection for this if it does three things for every `tool_use` response: it echoes the `content` unchanged as an `assistant` message, replies with only `tool_result` blocks (one per client call), and resends the same `tools`.

On later requests, keep three separate entries in `messages`, in this order: the first response, your `tool_result` message, and the next response. Also send back the `container` ID if the response includes one, and the same `mcp_servers` if the waiting block is `mcp_tool_use`. Resumable Messages (beta) has its own steps.